**If my prompt-blocking hook crashes, the prompt gets blocked by default, right? That seems like the safe behavior.**

It works the other way. When a Claude Code mod's `prompt.submit` hook throws an error or times out before it has called `next` (the function that passes the event on to later handlers and Claude Code), Claude Code skips the hook, and the prompt is sent as if your check weren't there. A hook that runs a slow command or hits an exception therefore lets the prompt pass. If you want a failure to stop the prompt, add a `.catch` handler to the hook. For reference, the value that stops a prompt in `prompt.submit` is `{ drop: 'the reason' }`, returned without calling `next`.